**`availableDisplayModes` must allow `fullscreen` for `preferredDisplayMode` to work**

`availableDisplayModes` declares the display modes that an MCP App view (one rendered instance of the app's UI) supports. The view's script passes it in the second argument of the MCP Apps SDK `App` constructor. If the list doesn't include `fullscreen`, the view doesn't support that mode, and it stays in the conversation on the web and in Claude Desktop even when the server sets `preferredDisplayMode` to `fullscreen` to request the side panel. With no list at all, Claude treats the view as supporting both `inline` and `fullscreen`.

```js
// Second argument of the App constructor: no fullscreen support
{ availableDisplayModes: ["inline"] }
```